# Questions about removing GitHub accounts from a Claude organization

These answers apply to Owners on Team and Enterprise plans who manage Claude GitHub App links, which Claude Code uses, on the Git providers page.

**How do I end the link to a GitHub organization?**
Open its row menu and select **Unlink from this workspace**.

**Does that uninstall the app?**
No, the Claude GitHub App stays installed. The organization can be linked again unless you limit which accounts can be linked or uninstall the app from it on GitHub.

**What about a member's personal GitHub account?**
Its owner ends the link by uninstalling the app. When you limit which accounts can be linked, through an allowed list and the **Only allowed accounts can be linked** setting, linked personal accounts are visible to you on the page and you can unlink them yourself.

**Where are the accounts I haven't approved?**
Organizations are under **Not allowed**, and personal accounts are under **Linked personal accounts**. Select linked accounts and click **Unlink** to remove them, or click **Allow** for those you want to keep.

**How does Disallow differ from Unlink?**

| Action on an allowed account | Allowed list | Link |
| :- | :- | :- |
| **Disallow** | Removed | Kept |
| **Unlink** | Removed | Ended |

To disallow an account, select it under **Allowed** first.

**Which Compliance API activity types cover these changes?**
For Enterprise plans, unlinking is `github_app_installation_unlinked` and linking is `github_app_installation_linked`.